**Q: Plain `messages.create` call, nothing fancy. Zero data retention eligible or not?**

Eligible, with one condition: restrictions apply to Covered Models. Zero data retention (ZDR) eligibility for the Claude Messages API covers standard API calls for generating Claude responses, and a basic request in the Python SDK is that kind of call:

```python
message = anthropic.Anthropic().messages.create(
    model="claude-opus-5-6",
    max_tokens=1024,
    messages=[{"role": "user", "content": "Hello, Claude"}],
)
```

The Messages API itself is available on every model, but that doesn't make ZDR eligibility unconditional. Check whether the model you call is one of the Covered Models, because the ZDR restrictions attach to that group. The applicable endpoint is `/v1/messages`.